**Q: How is Claude supposed to open sentences when the initiating-coverage skill writes an equity research report? I'm new to this kind of writing.**

With a number. The Task 5 (Report Assembly) reference of the initiating-coverage skill, part of the equity-research plugin in Anthropic's anthropics/financial-services GitHub repository, marks "Lead with Numbers" as a critical rule. A sentence should carry a quantified metric rather than a general impression. Its illustrative examples of correct phrasing include "Revenue increased 150% YoY to $250M in Q4 2024, driven by..." and "EBITDA margin expanded 500bps to 30% vs. 25% in FY2023", where YoY means year over year and bps means basis points. It marks "The company saw strong revenue growth this quarter..." as incorrect.